To have sandboxes on Kubernetes keep the egress default that they had in self-hosted Claude Managed Agents 0.14.0 or earlier, you now spell it out with three settings in each sandbox values file. Two of them are `egress.cmaServer` and `egress.clusterCIDRs`. The third is `egress.mode`, which `helm upgrade` requires for this upgrade, and the value that matches the old default is `publicInternet`.